# Picking the right interface: four administrative jobs on Claude Platform

Several tools released in late 2026 let administrators script work, and each covers a distinct job.

**Defining workspaces or agents as code.** Choose the Terraform provider, launched in beta on December 3, 2026, and installed from the Terraform Registry as `anthropics/anthropic`. On the organization side it handles resources such as workspaces, service accounts, Workload Identity Federation issuers and federation rules. On the Claude Managed Agents side it handles resources such as agents, environments, vaults and skills.

**Changing what a Claude Tag Access bundle contains.** Choose the Claude Tag API. On December 3, 2026, it gained endpoints that read and replace a bundle's GitHub repositories and its plugins. They were in beta for Claude Enterprise organizations and use the `experimental-claude-tag-2026-10-21` beta header.

**Setting storage and keys for Enterprise Frontier Safeguards on Google Cloud.** Choose the data controls API, a beta added on November 24, 2026. Enterprise Frontier Safeguards is Anthropic's Zero Data Retention offering that sends encrypted copies of prompts and responses to the customer's bucket. For a project on Google Cloud's Agent Platform, this API sets which Cloud Storage buckets and Cloud KMS keys it uses. Setting either one requires approval from Anthropic.

**Finding remote sessions that were recently active.** Choose the Compliance API's remote session list. A December 3, 2026 change let it limit results to sessions with activity since a chosen time:

```
order_by=updated_at&updated_at.gt=<time>
```

`updated_at.gte` works in place of `updated_at.gt`, and either is used together with `order_by=updated_at`.